Guests share wedding pictures in every shape through a photo album service, which needs to predict the size at which Claude processes each one. This Python function returns that size, before padding:

```python
import math

def resized_size(width, height, max_edge, max_tokens):
    def fits(w, h):
        return (math.ceil(w / 28) * 28 <= max_edge and math.ceil(h / 28) * 28 <= max_edge
                and math.ceil(w / 28) * math.ceil(h / 28) <= max_tokens)
    if fits(width, height):
        return width, height
    if height > width:
        h, w = resized_size(height, width, max_edge, max_tokens)
        return w, h
    aspect = width / height
    lo, hi = 1, width  # lo always fits; hi never fits
    while lo + 1 < hi:
        mid = (lo + hi) // 2
        if fits(mid, max(round(mid / aspect), 1)):
            lo = mid
        else:
            hi = mid
    return lo, max(round(lo / aspect), 1)
```

A picture that already fits comes back unchanged. Portrait pictures have their sides swapped, and a binary search finds the largest width that fits. The service passes 2576 and 4784 for Claude 4.7 and later models, or 1568 and 1568 for all others. Python's `round()` sends exact halves to the even neighbor, as the Claude API does, and a port to another language must keep that behavior.